**Q: We suspect a vendor's material on one of our nonconformances. When does the claude-for-manufacturing quality register actually show it as supplier-caused, and where would I go for the supplier side?**

The quality register record has a `supplier_caused` field, a boolean or null, written by the `root-cause-capa` skill. It is true only when the supplier-caused flag was raised, and it stays null until the matter has been investigated, so a suspicion alone does not set it. The flag has its own handoff contract, `supplier-caused-flag.md`, emitted by `root-cause-capa` and consumed by `supplier-quote-request` in chain 5 (supplier escape to alternate source). The supplier signal itself lives on the plugin's Supply Chain page.